On Claude Platform on AWS, the Messages API model list for classifier refusals draws on four families and leaves out Claude Mythos entirely. It names Claude Fable 5.2, Claude Fable 5.1, Claude Fable 5, Claude Opus 5.6, Claude Opus 5.5, Claude Opus 5, Claude Sonnet 5.6, Claude Sonnet 5.5 and Claude Haiku 5.5, with the status Available. A classifier refusal is a normal response, with HTTP status 200, that holds no answer or part of one because a safety classifier declined the request.